A `401` logged before a member signs in is expected on a Claude Enterprise MCP tunnel. Success looks like `200` or `202` logged at the time the tool call was made. Any other value for that call, or a missing entry, sends you looking for the point of failure. These codes are the MCP server's response, found in `status` on the `mcp-proxy` log's `request completed` line whose `request_host` matches the connector's hostname.